`@Guide` describes a property of a struct marked `@Generable`, the annotation that makes a Swift type requestable from a model. With Claude for Foundation Models (beta, Apple's OS 27 betas), you name that type in `generating:`, and Claude returns a value of it through the structured outputs feature. The chosen model's capabilities must include structured output.

```swift
@Generable
struct Trip {
  @Guide(description: "Destination city") var destination: String
  @Guide(description: "Length in days") var days: Int
}

let response = try await session.respond(to: "Plan a trip to Tokyo.", generating: Trip.self)
print(response.content.destination)
```